**Frequently asked questions about input file paths in Claude Managed Agents**

These answers cover files attached to a Claude Managed Agents (beta) session as resources of `type: "file"`.

*What has to happen before a file can be attached?*
It has to be uploaded through the Files API. In TypeScript, `client.beta.files.upload({ file: fs.createReadStream("data.csv") })` returns a file object. Its `id` is then passed to `client.beta.sessions.create` inside `resources`, next to `agent` and `environment_id`:

```ts
resources: [
  { type: "file", file_id: file.id, mount_path: "/data.csv" }
],
```

*Does that entry put the file at `/data.csv`?*
No. Every file's `mount_path` is rooted under `/mnt/session/uploads/`, so this one appears at `/mnt/session/uploads/data.csv`.

*Which path should my prompt mention?*
The full one. Tell the agent to open `/mnt/session/uploads/data.csv`, not the shorter value that you gave as `mount_path`.

*Can I leave `mount_path` out?*
Yes, the field is optional. The file is then placed at `/mnt/session/uploads/<file_id>`, with the file's ID as its name.

*What form should the value take, and can it include folders?*
When you set it, use an absolute path. Folders are fine, because parent directories are created automatically. A value of `/inputs/q3/data.csv` yields `/mnt/session/uploads/inputs/q3/data.csv` with no preparation.

*Can the agent edit the file in place?*
It cannot. Attached files are mounted read-only, so the agent saves any modified version under a new path.

*Where does the agent start working?*
Its working directory defaults to `/workspace`, which is a different location from the uploads directory.